**I'm on an old Claude Code build, and "Usage credits required for 1M context" comes back on every request. Even `/compact` fails. How do I get unstuck?**

Run `/clear`. On Claude Code versions before v2.1.172, this error, which means your plan includes the 1M-token context window only through usage credits, repeated on every subsequent request including `/compact`. The `/clear` command recovers the session on those versions.

Older builds also word the hint differently. Before v2.1.268, the message didn't mention restarting and ended with:

```text
run /usage-credits to turn them on, or /model to switch to standard context
```

From v2.1.268, the message can add that the credits take effect after you restart Claude Code.